The prompt audit in Anthropic's support-desk evaluation, which removed patterns written for older models, cut cost per ticket by 14% in both migrations tested. Its effect on accuracy was uneven. For prompts written for Claude Opus 4.8 and run on Claude Opus 5, correct resolutions rose from 92% to 97%, and the gain has a 95% confidence interval of 3 to 8 points. For the move from Claude Sonnet 4.6 to Claude Sonnet 5, accuracy differences were within noise. The set held 44 tickets.